**What exactly do I type for the auth line in curl?**

*Beginner here. I signed in with the `ant` CLI and I understand that I now have an "access token", but I don't know how to attach it to a Claude API request in my terminal. Is there a one-liner?*

There is. The Claude API expects that token as a bearer token, meaning the `Authorization` header holds the word `Bearer`, a space, and then the token. Add this flag to your `curl` command:

```bash
-H "Authorization: Bearer $(ant auth print-credentials --access-token)"
```

Your shell runs the command inside `$(...)` and drops its output, the active profile's access token, into the header. Don't use `x-api-key` for this token, since that header is only for API keys.